**Generated tests that match the style, get run, and report gaps**

New tests for existing code are most useful when they resemble the project's other tests and are known to pass. Claude Code, the coding agent from Anthropic, delivers both: having read the file under test, such as `src/billing/invoice.ts`, and a reference directory, such as `tests/billing/`, it writes a fresh test file in the same style and executes it. Any obvious holes left in coverage are pointed out, and the developer is asked whether they should be filled.